When a tool search in the Claude API beta Messages API ends in an error instead of a list of tool references, the response gives a code and possibly a message. The code, in `error_code`, is `execution_time_exceeded`, `too_many_requests`, `unavailable` or `invalid_tool_input`. The message, in `error_message`, may be null, so a parser has to accept both a string and null. This object's type is `tool_search_tool_result_error`.